**Writing rules for 0.20.0: rename the actions or add to them?**

*I maintain the custom authorization service for our self-hosted Claude Managed Agents install. I also have no idea what the new actions are called.*

Add them. Put the new action names into your rules and grants next to the existing ones, and do it before the servers are upgraded. The old release still uses the old names, so those stay for as long as you might roll back.

To get the names, open the documentation shipped in the new release's archive and search it for `authorizer@v1`. That search leads to the table of names. Expect more than one-to-one renames, since 0.20.0 also splits some actions into narrower ones.